`CLAUDE_CODE_MESSAGING_TOKEN` is a token that Claude Code v2.1.228 or later exports to hooks and Bash commands in sessions that bind an inbox socket. The inbox socket is the path to which other sessions on the machine deliver messages. A script can send this token when it posts to the socket. The value can't be supplied through the `env` block of a settings file. A user who shares the token by accident can revoke it.